Getting discounted pricing from the first token on Claude Platform on AWS depends on order: acceptance has to come before usage, since earlier usage cannot be discounted after the fact. The thing to accept is the private offer, whose terms come from your Anthropic account representative. You are prompted to accept it in AWS Marketplace when you sign up on the platform's service page, after the AWS Console has looked up any offer tied to your account.